**I'm pretty new to Ubuntu. I've downloaded the Claude desktop .deb file, so how do I actually install it? I tried apt and it complained about an "Unsupported file".**

There are two ways to install a downloaded `.deb` of the Claude desktop app for Linux, which is in beta. You can open the file with a software installer such as GNOME Software, or you can run apt from the directory that holds the file:

```bash
sudo apt install ./claude-desktop_*.deb
```

The message `E: Unsupported file ./claude-desktop_*.deb given on commandline` means the `*` pattern matched no `.deb` file in the directory your terminal is currently in. Make sure the download finished, move into the directory that contains the file, and run the command again.